`WAVE n FLOOR f` and `CONCLUDE` are two of the verdicts that ledger.py prints in the check step of `/math-proof:siege`, a skill in Claude Code's math-proof plugin. `WAVE n FLOOR f` moves round r on to its wave of workers, using the query files DIR/round{r}_q1.md through DIR/round{r}_q{n}.md in the run directory DIR; f is the fewest queries of the wave that may come back answered or partial. `CONCLUDE` ends the round loop and leads to the proof tail, the steps that follow the rounds. After either verdict, DIR/round{r}_summary.md is copied over DIR/summary.md.